**Q: How can I tell, while a session is running, whether my Managed Agents agent is really looking at its memory or saving anything?**

Watch the `agent.tool_use` events in the session stream. In Claude Managed Agents, an attached memory store (public beta as of April 2026) is mounted under `/mnt/memory/`, so look for that string in the `file_path` or `command` field of the event's `input`. The event's `name` gives the tool used. In Python, with `stream` opened by `client.beta.sessions.events.stream(session_id)`:

```python
for event in stream:
    if event.type == "agent.tool_use":
        inp = event.input or {}
        target = inp.get("file_path") or inp.get("command", "")
        if "/mnt/memory/" in str(target):
            print(f" [memory] {event.name}: {target}")
    elif event.type == "session.status_idle":
        break
    elif event.type == "session.status_terminated":
        break
```

A saved note prints a line such as `[memory] write: /mnt/memory/shopper-preferences/preferences.md`.